API keys for Claude Platform on AWS come from the AWS Console; the Claude Console does not generate them. A key is one of two ways to authenticate a request, the other being AWS credentials. The Anthropic SDK offers a separate client class for this platform, in beta, named `AnthropicAWS`, with language-specific forms such as `AnthropicAws` in TypeScript, `AnthropicAwsClient` in C#, and `Anthropic::AWSClient` in Ruby.